Midway through assembling a long report on a newly covered company, a team lead wants a checkpoint. The background material has been moved into Word, and he needs numbers that show whether that stage is done.

The initiating-coverage skill, part of the equity-research plugin in Anthropic's financial-services repository, states the expected result. Phase B of Task 5 (Report Assembly) copies the Task 1 company research into the DOCX file and inserts charts. When it ends, pages 6-17 should be complete: about 12 pages, 6-8K words, and 8-12 embedded charts.

The word count equals the length of the Task 1 research document, which is reused almost verbatim. The full report targets 30-50 pages, 10,000-15,000 words and 25-35 charts, so work remains. Phase C comes next, adding financial analysis that requires new writing.